`PushMessages` on the C# tool runner (beta) for the Claude API is not an approval gate. You can call `runner.PushMessages(...)` from the loop with the assistant message and your own `tool_result` blocks, but the tool function executes all the same. The check therefore goes into the tool's `Run` method: when approval is refused, `Run` skips the work and returns a "user declined" result. The similarly named methods in TypeScript and PHP can stop a function, so code ported from those SDKs needs its gate moved. A manual loop is the recommended design for human-in-the-loop approval.